Asking Claude from inside an artifact, a beta of Claude's Artifacts feature announced on November 30, 2026, takes two steps. The user selects the Claude icon in the corner of the artifact and then types what they would like changed. Two conditions apply to the artifact: it must be an eligible one, and the user must be able to edit it.